When Claude calls tools while streaming, a developer usually needs both the live events and the finished message of each turn. The beta tool runner in the Claude TypeScript SDK supplies both when created with `stream: true`. Iterating the runner gives a `messageStream` for every iteration, iterating that stream gives its events, and awaiting `finalMessage()` on it afterward gives the whole message.

```typescript
// runner = client.beta.messages.toolRunner({ ..., stream: true })
for await (const messageStream of runner) {
  for await (const event of messageStream) {
    console.log(event.type);
  }
  const message = await messageStream.finalMessage();
  console.log(message.stop_reason);
}
```